**Must I buffer the whole reply in case another model takes over?**

*I figured that with Claude API server-side fallback on, live text is off the table, since the first model might be refused midway.*

Buffering isn't required. Server-side fallback is the beta feature (`server-side-fallback-2026-07-01`) that retries a request on another model after a safety classifier's refusal, provided the request includes `fallbacks`. A streaming application can display text as it arrives, mark the point where another model takes over, and find which model answered.

Structured outputs need extra care. When a refusal comes partway through a stream, unfinished JSON can appear before the `fallback` block, so parse the last `text` block. A request with a schema might also get no fallback at all.